**My token counts went up once I added tools to my Claude API calls. Where are the extra tokens coming from?**

Look in three places. Your tool definitions in the `tools` parameter count, including each tool's name, description and schema. So do `tool_use` content blocks, the structured calls that Claude makes, which are counted both in API responses and in API requests that carry them. Finally, `tool_result` content blocks, in which your code sends a tool's output back to Claude, add tokens to requests. Separately from those three, the API automatically includes a special system prompt that enables tool use, and its tokens are added as well.